Significant Deficiency is one of three categories the sox-testing skill uses to classify SOX control deficiencies; the skill is part of the finance plugin in Anthropic's knowledge-work-plugins repository. It defines the term as "A deficiency (or combination) that is less severe than a material weakness but important enough to merit attention by those responsible for oversight." The label can therefore apply to a single deficiency or to several combined. Qualified financial professionals should review any such assessment before it is used in audit documentation.